**My understanding is that hookify's file rules can only look at file names, not at the code being written. Is that right?**

No, the hookify plugin's `/hookify` command file suggests patterns of both kinds for rules on the `file` event, the event that matches the Edit, Write and MultiEdit tools. For code patterns it offers:

```
console\.log\(|eval\(|innerHTML\s*=
```

This matches calls to `console.log(` or `eval(`, and assignments to `innerHTML`. For file paths it offers:

```
\.env$|\.git/|node_modules/
```

That one matches a path ending in `.env`, or a path containing `.git/` or `node_modules/`. The backslashes make the dots and parentheses literal characters in the regular expression.